The Ordinal connector, listed in the Claude marketplace, lets Claude work inside a user's workspace on Ordinal, a LinkedIn-first social media platform for B2B teams. According to the listing, a user can go "from idea to published post, and from published post to results, without leaving the conversation." Both stages, getting a post out and seeing how it did, happen in the chat with Claude.